**The order of the road trip planner's README steps**

The setup walkthrough for Anthropic's road trip planner quickstart tells you to work through the README's four steps in order once the app is running. Step 2 is the vault demo, and it only lands after a real conversation exists. Step 3 is the model picker built on `agent_with_overrides`. Step 4 is the multi-agent review, which needs a request for a full itinerary; a one-fact question is not enough.